California and Texas can call for different employment rules, so a policy suited to the first may be wrong or unnecessary in the second. One way to handle that is to write a single core policy, attach a supplement for each state whose rules require something different, and mark the places where the law is currently changing. This is the stated approach of `policy-drafting`, a skill in the employment-legal plugin of Anthropic's anthropics/claude-for-legal repository, which limits the supplements to the jurisdictions where the company has employees.